**`--hide-token-from-sandbox`**

`--hide-token-from-sandbox` is a flag for Claude Code's self-hosted runner. With it, commands running in the Bash sandbox are given a stand-in for the session token. Claude Code 2.1.353 added the flag on December 18, 2026, with one platform exception: it was not available on Windows.

```
--hide-token-from-sandbox
```